**Questions and answers: Claude plans, usage limits, and Claude Fable 5.2**

These answers reflect Anthropic's article "Using Claude Opus 5.5 as your daily driver for knowledge work," published November 12, 2026.

*Which model is the default?*
As of that date, Claude Opus 5.5 was the default in Claude for Pro, Max, Ultra, and Team plans.

*Does the choice of model affect my limits?*
Yes. On those same four plans, higher-priced models use limits faster.

*How do the models differ in speed?*
Anthropic rated Claude Haiku 5.5 as Fastest and Claude Sonnet 5.5 as Fast. Claude Opus 5.5 and Claude Fable 5.2 were both rated Moderate.

*Can I use Fable 5.2 on my plan?*
It is available on all paid plans, but how it draws on usage depends on the plan. Pro plans don't include Fable 5.2 in their limits outside limited-time launch offers, and neither do standard seats on Team and seat-based Enterprise plans. For those users it runs on usage credits.

*What kind of work is Fable 5.2 meant for?*
Anthropic describes it as the model for the most ambitious, open-ended technical work, naming coding, finance, and the sciences as example fields. It is also recommended for the most demanding reasoning and for long-running work. Two examples are deep multi-step research and coding that can be handed off to a large team of subagents running for hours.

*Should I switch away from the default to Fable 5.2?*
For most knowledge work, Anthropic advises beginning with Opus 5.5. The move to Fable 5.2 comes when a project's scope and complexity call for it.